**Three effects of a served retry in Resumable Messages**

Resumable Messages (Claude Platform, beta) lets a failed resuming request, meaning one that carries a resumption token, be sent again with the same token. Whenever the API serves such a retry, three things follow. The retry is billed. It generates new output. It can also run server tools again. If the attempt that failed was a stream, the app should take that stream's new output off its display.